A coding assistant built on `claude-opus-5` might stream long refactors more slowly than its users would like. The Claude Platform option that speeds up token output for that model is still a research preview, so the team's first move is to ask their account manager for access. The option can be used only on the Claude API, either in Messages API requests or in Managed Agents. Its name is fast mode, and it keeps the same model while running a faster inference configuration.